**Q: How do I kick off On-Call Kit setup, and does it run through to the end?**

Say this in your Slack incident channel, or type the same thing in a Claude Code session opened in the repo:

```
@Claude run the oncall-setup skill
```

It does not run through unattended. Setup in Anthropic's On-Call Kit is gated: each phase stops when it is done and waits for a human to sign off before the next one begins. Nothing activates until the final phase. The oncall-setup skill, like the kit's other skills, is a markdown instruction file that tells Claude how to do one job.